**Q: I'm new to quality work. How do I know when I've got past the symptom and reached the actual root cause?**

The root-cause-capa skill in Anthropic's Claude for Manufacturing plugin gives Claude a stopping rule that you can use too: keep pushing until the answer is something a system-level change could prevent. The skill separates the two by what they tell you. A symptom tells you who to talk to. A root cause tells you what to change so the problem cannot happen again. That second kind of answer is what D7 needs, D7 being the "Prevent recurrence" discipline in the 8D, the eight-discipline problem-solving format that the skill drafts.